A developer who wants full control over what an agent retains needs a way to take memories out and to manage them programmatically. Storing each memory as a file provides that: a file can be exported, and it can be managed on its own through the API. Anthropic uses this file-based storage for memory in Claude Managed Agents.